**Using a secret the agent never sees**

To keep a secret hidden from a Claude Managed Agents agent, a vault can hold a placeholder whose real value is swapped in only as the request leaves. Two allow-lists must both permit the destination host: the environment's networking and the credential's own `networking.allowed_hosts`. Substitution covers header and body by default through the API, or only the header for Console-created credentials, and `injection_location` `{header, body}` optionally scopes it. Signature-based clients such as SigV4 break under this approach, and self-hosted environments do not support it yet. The credential category is `environment_variable`, keyed by `secret_name`.